A founder of a small insurance-tech startup has an agent that customers love, but the monthly Claude API bill is growing faster than revenue. She wants a structured way to bring spending down and has no idea which change to try first.

The Claude Cookbook guide "Cost Optimization on the Claude API", published August 9, 2026, is written for this situation. It is an eval-driven guide to running agents on frontier models at production cost, and it applies the Claude API's cost levers one at a time. An eval is a test that measures the quality of the agent's results. The guide lays out the checklist that Anthropic's Applied AI team runs builders through to bring API spend into line without sacrificing product quality. It comes as a Python notebook; running it top to bottom costs about $40 in API credits.